# Dynamic headers for MCP servers in Claude Code plugins

A plugin's entry for a Model Context Protocol (MCP) server can carry a fixed `headers` block, but some credentials change or expire. For these, the plugin-dev toolkit's MCP authentication reference describes a headers helper: a script, named in the `headersHelper` field, that outputs the headers as JSON. It names four situations that suit this approach: short-lived tokens that need refresh, tokens with HMAC signatures, time-based authentication, and dynamic tenant or workspace selection.

JWT tokens are generated this way. The sample `generate-jwt.sh` obtains the token from a library or an API call, shown as `generate-jwt-token`, and echoes one header:

```bash
#!/bin/bash
JWT=$(generate-jwt-token)

echo "{\"Authorization\": \"Bearer $JWT\"}"
```

The server entry then contains `"headersHelper": "${CLAUDE_PLUGIN_ROOT}/scripts/generate-jwt.sh"`.

APIs that require request signing get a second sample, `generate-hmac.sh`. It takes a timestamp, signs it with a secret key using HMAC and SHA-256 through `openssl`, and prints three headers:

```bash
#!/bin/bash
TIMESTAMP=$(date -Iseconds)
SIGNATURE=$(echo -n "$TIMESTAMP" | openssl dgst -sha256 -hmac "$SECRET_KEY" | cut -d' ' -f2)

cat <<EOF
{
  "X-Timestamp": "$TIMESTAMP",
  "X-Signature": "$SIGNATURE",
  "X-API-Key": "$API_KEY"
}
EOF
```

Tenant selection does not always call for a script. The same reference shows two patterns built on environment variables alone. One adds `"X-Workspace-ID": "${WORKSPACE_ID}"` to the headers beside the Bearer token. The other places the tenant in the address, as in `"url": "https://${TENANT_ID}.api.example.com/mcp"`. Each user exports their own `WORKSPACE_ID` or `TENANT_ID` value.